**Homepage is on `example.com`, which is proven. Adding `https://accounts.example.com/callback` as a second redirect to the live app. Review or no review?**

No review. On a live Sign in with Claude OAuth app, a new redirect URI (the address that the browser returns to after sign-in) skips review when it falls under the same proven domain as the homepage or as a redirect URI that is already registered. A proven domain is one verified through a DNS TXT record in the Claude Console, and it covers its subdomains.

Two things must be on a proven domain: the new URI and the homepage. Your case meets both, because `accounts.example.com` is a subdomain of `example.com`. Signing in with Claude is a Beta Service, so the rules can change.